**How do I get the exact Java syntax for refusal fallbacks with Claude?**

*My plan was to take our working TypeScript version and rewrite it line by line.*

Skip the rewrite and start from the runnable programs under `examples/` in `https://github.com/anthropics/anthropic-sdk-java`. For exact per-language syntax, the reference is that language's own SDK repository, not a translation of another language's example.

The Anthropic SDKs spell the same thing differently. The beta managed-agents namespace for agents is a good illustration:

```
TypeScript: client.beta.agents
Java:       client.beta().agents()
Go:         client.Beta.Agents
PHP:        $client->beta->agents
```

The Java refusal-fallback examples show client-side middleware registration, fallback state and the server-side `fallbacks` parameter in Java's own form. Every SDK repository except Rust has these refusal-fallback examples.